**What's the method and path for listing a Claude Tag Bundle's domains?**

Use a GET request. List Bundle Domains, a beta organization endpoint of the Claude API, lives at `/v1/organizations/claude_tag/bundles/{bundle_id}/domains` on the host `https://api.anthropic.com`. Replace `{bundle_id}` with the identifier of the Claude Tag Bundle you want to inspect. With a real-looking identifier, the request line reads:

```
GET https://api.anthropic.com/v1/organizations/claude_tag/bundles/capp_011CZkZjLP1cWxj5EtMmdgbq/domains
```

The path segment is `claude_tag` with an underscore, and it sits under `/v1/organizations`. The response lists the hosts that the Bundle allows or blocks, ordered newest first by `created_at`.